# Questions and answers about working with Claude Tag in Slack

Claude Tag is Claude as a member of a team's Slack workspace. These questions cover where it can be used and when it acts.

**Where in the workspace can I work with Claude?**
There are three places. A DM is between you and Claude, a public channel is open to anyone on the team, and a private channel serves a specific group.

**Is Claude a different assistant in a private channel than in a DM or a public channel?**
No. Claude itself is the same in each. The differences lie in who can join the work, in what Claude can reach, and in where it keeps what it learns.

**Does Claude only ever handle one request at a time when I ask?**
Answering a single request is just one of its modes. Claude Tag can also run routines on a schedule, and it can hold a standing responsibility that it acts on when something happens in the channel.

**Can Claude answer a message that doesn't tag it?**
Yes, under a condition. You name the kinds of untagged messages that Claude should answer, and it can then respond to those kinds in the channel.

**I want a task repeated at regular times. Which capability fits?**
A routine fits, because routines run on a schedule. If the task should follow an event in the channel instead of the clock, a standing responsibility is the match.